**The preserved-thinking check**

The preserved-thinking check runs when a transcript containing `thinking` blocks is sent back to a model that has preserved thinking, such as Claude Fable 5.2, Claude Mythos 5.1 or Sonnet 5.5. Each block's `signature` records the conversation that produced it: the top-level `system` prompt, the set of `tools` and the earlier messages. The Claude API recomputes that record from what the client sent and requires a match. An integration that changes nothing already sent, even indirectly, never notices that the check exists.